**One detail she keeps retyping**

Each morning Yuki, a QA engineer, starts her Claude chats by typing that her team writes its test reports in British English. The detail didn't come across when she imported her context from another AI provider. Her company's Team organization is one of the small number still using Claude's legacy memory experience.

She can add specific information to Claude's memory herself. In the updated Settings layout, she goes to **Settings > Your Claude** and selects "Manage" next to **Your memory**. In the older Settings layout, she goes to **Settings > Capabilities** and clicks "View and manage memory." From there she adds the information as an edit. This fills gaps left by imports, which are experimental and may not always be incorporated successfully.